**Q: I've been putting off giving my Claude API assistant more tools because I assume every new capability means reworking my conversation loop. Is that true?**

No. Once the core tool-handling code exists, you can expand the assistant without restructuring it. The pattern taught in the Claude Academy course "Building with the Claude API" is modular. In its Python example, a new tool needs a function, a schema, an entry in the tools list inside `run_conversation` (the conversation loop), and a case in `run_tool` (the router that matches tool names to functions). The new tool then plugs into the conversation flow and tool-handling logic you already have. The course's reminder system grows this way, adding `add_duration_to_datetime` and `set_reminder` next to `get_current_datetime` by extending the tools list and the router.